Before approving an AI budget line, a foundation board member asks a blunt question: if software does the analysis, what is left for the staff, and who answers for the findings?

Bulbul Gupta, CEO and President of Pacific Community Ventures (PCV), addressed this division of labor in Anthropic's case study on the community lender. PCV uses Claude to tag spoken worker survey responses collected through AIKKA, its voice survey tool. "Claude has brought the analysis time down massively," Gupta said. In the same breath she placed responsibility with people: "It's still on our team to monitor, evaluate, and assess the insights, and communicate the 'so what' to external stakeholders." In Gupta's account, Claude shortens the analysis, while PCV's staff keep the jobs of checking the insights, judging them and explaining their meaning to people outside the organization.